**The `modelPricing` managed setting**

`modelPricing` is a managed setting that Claude Code added in version 2.1.243. With it, an organization's contracted per-model rates and discount multiplier are used in place of list price. It affects three places where costs are reported: the `/cost` command, the status line and telemetry cost figures.